**I assumed every code execution error code could come from any operation. Do I need to check for `file_not_found` on shell commands too?**

That code belongs to the text editor. The Claude API's code execution tool gives Claude two sub-tools, `bash_code_execution` for shell commands and `text_editor_code_execution` for viewing, creating and editing files, and each has one error code specific to it.

The text editor returns `file_not_found` when a view or edit operation targets a file that doesn't exist. Bash returns `output_file_too_large` when a command's output goes over the maximum size.

The codes that both sub-tools share are `unavailable`, `execution_time_exceeded`, `invalid_tool_input` and `too_many_requests`. So a Bash handler needs those four plus `output_file_too_large`, and a text editor handler needs those four plus `file_not_found`.